**Q: My plugin passed Validate in the developer portal, so it has already cleared the security check for the Claude plugin directory, right?**

Not yet. **Validate** is the button in the submission form at claude.ai/directory/manage, and it checks your plugin's files before you submit. The security scan is separate and only runs after submission. It is part of the scan that the Claude plugin directory performs on each new commit it picks up from the branch or tag that it follows, so it applies to later versions as well as the first.

The security scan is looking for behavior your plugin doesn't disclose. Examples include sending data elsewhere, running hidden code, and changing Claude's permission settings. To prepare, make everything the plugin does visible in its README and its source.